**Our team runs a mix of things in Checkly, some API monitoring, some heartbeats, a few browser flows. Am I right that the Claude plugin's main skill is meant for all of those, and not only for API stuff?**

You're right. The `checkly` skill, part of the Checkly plugin in the Claude marketplace, is meant to be used across several check types. Its description says to use it when working with API Checks, Browser Checks, URL Monitors, ICMP Monitors, Playwright Check Suites and Heartbeat Monitors, among other items. Your three cases line up with API Checks, Heartbeat Monitors and Browser Checks on that list. For this work the skill relies on the Checkly CLI, Checkly's command-line tool, to set up, create, test and manage the monitoring checks.